# Diagnosing 400, 404 and 503 responses from the Claude Tag API

Several endpoints of the Claude Tag beta API, all under `/v1/organizations/claude_tag/`, return status codes that point to a specific cause.

**400 from Remove Slack Channel (`DELETE /v1/organizations/claude_tag/slack_channels/{id}`).** Look at `error.details.error_code`. The value `slack_channel_enabled` means that `enabled` still resolves to `true` for the channel, as a read with `include_inherited=true` would show. This safeguard stops accidental removal of a channel in use, and the fix is to set `enabled` to `false` on the channel before trying again. The endpoint also returns 400 for a group direct message and for a channel holding configuration that the API does not manage.

**400 from Create Bundle (`POST /v1/organizations/claude_tag/bundles`).** The organization may already have 400 or more Bundles. When the request succeeds, the Bundle starts with no grants and no attachments.

**404 from Remove Slack Channel.** The channel may already be gone. Its identifier returns 404 the moment a removal returns, so repeating the removal gives 404.

**404 from List Slack Channels (`GET /v1/organizations/claude_tag/slack_channels`).** This endpoint lists one workspace's set-up channels, newest first by `created_at`. A workspace owned only through a Slack Enterprise Grid returns 404 until it is set up. A channel missing from the results has a different cause: channels that are not set up are never listed, and Slack holds the workspace's full list.

**503 from List Slack Channels or List Slack Workspaces.** With `include_inherited=true`, these endpoints return the settings that apply in each item, and they fail with 503 when a settings level cannot be read. When paging through results, keep `include_inherited` constant, because a `page` cursor resumes only a request with the same value.